**Why are there two region keys for Bedrock?**

*I see `inferenceBedrockRegion` and `inferenceBedrockSsoRegion` in the Claude Desktop on 3P keys. Aren't they duplicates? I was going to set only one.*

They describe different AWS services, so one doesn't replace the other.

- `inferenceBedrockRegion` is the AWS region for the Amazon Bedrock runtime endpoint. It is a string, available since Claude Desktop 1.2581.0.
- `inferenceBedrockSsoRegion` is the home region of IAM Identity Center, used for in-app AWS sign-in. It is a string, available since 1.6259.0.

The values can differ, as in this `.mobileconfig` fragment:

```xml
<key>inferenceBedrockRegion</key>
<string>us-west-2</string>
<key>inferenceBedrockSsoRegion</key>
<string>us-east-1</string>
```

A Bedrock configuration always supplies the runtime region. The SSO region goes in alongside the other three SSO keys when you use in-app AWS sign-in.